Working in a notebook, a developer at a moving company wants to see one complete exchange: the service description sent up front, a rate lookup in the middle, and a final answer that credits both. The Claude Messages API accepts the whole history in one request, and the Python SDK has a type for each block. Search results (citable content with a source and title) appear twice here, first in a user turn and then inside the tool result.

```python
from anthropic import Anthropic
from anthropic.types import (
    SearchResultBlockParam,
    TextBlockParam,
    ToolResultBlockParam,
    ToolUseBlockParam,
)

client = Anthropic()

knowledge_base_tool = {
    "name": "search_knowledge_base",
    "description": "Search the company knowledge base for information",
    "input_schema": {
        "type": "object",
        "properties": {"query": {"type": "string", "description": "The search query"}},
        "required": ["query"],
    },
}

def result(source, title, text):
    return SearchResultBlockParam(
        type="search_result",
        source=source,
        title=title,
        content=[TextBlockParam(type="text", text=text)],
        citations={"enabled": True},
    )

response = client.messages.create(
    model="claude-opus-5-6",
    max_tokens=1024,
    tools=[knowledge_base_tool],
    messages=[
        {"role": "user", "content": [
            result("https://movers.example.com/packing", "Packing Service",
                   "The crew packs, labels and loads every room."),
            TextBlockParam(type="text", text="What does packing include, and what does it cost?"),
        ]},
        {"role": "assistant", "content": [
            ToolUseBlockParam(type="tool_use", id="toolu_01A09q90qw90lq917835lq9",
                              name="search_knowledge_base", input={"query": "packing rates"}),
        ]},
        {"role": "user", "content": [
            ToolResultBlockParam(
                type="tool_result",
                tool_use_id="toolu_01A09q90qw90lq917835lq9",
                content=[result("https://movers.example.com/rates", "Rates",
                                "Packing is billed per room.")],
            ),
        ]},
    ],
)
print(response)
```

All four block types come from `anthropic.types`, and the turn order is user, assistant, user.